A subtitling studio archives its message batch records by writing one file per group of results, so its script needs to see where each group ends. A loop that yields items one by one hides those boundaries.

Claude API list methods are paginated, and the Anthropic TypeScript SDK hands over a single page when the call is awaited. The page's items are in `page.data`. `page.hasNextPage()` reports whether more pages exist, and `await page.getNextPage()` retrieves the following one.

```typescript
const client = new Anthropic();

let page = await client.messages.batches.list({ limit: 20 });
console.log(page.data);

while (page.hasNextPage()) {
  page = await page.getNextPage();
  console.log(page.data);
}
```

Replacing each `console.log` with the studio's file writer produces one archive file per page. The first page is handled before the loop, because the loop body starts by moving to the next one.